A code reviewer is reading a pull request for a Zoom Video SDK bot on Linux. The change queues a message onto the main loop, and she wants to confirm that the message goes out once and that the allocated memory is freed.

The Zoom plugin's command channel example, in Anthropic's knowledge-work-plugins repository, shows the pattern to compare against. Its `g_idle_add()` callback, `sendCommandOnMainThread`, runs on the GLib main thread, where SDK calls are safe. It gets the command channel, broadcasts with `sendCommand(nullptr, ...)`, deletes the context, and returns `G_SOURCE_REMOVE` so that it runs once and does not repeat.

```cpp
static gboolean sendCommandOnMainThread(gpointer data) {
    auto* ctx = static_cast<SendCmdContext*>(data);
    IZoomVideoSDKCmdChannel* ch = ctx->sdk->getCmdChannel();
    if (ch) {
        ZoomVideoSDKErrors err = ch->sendCommand(nullptr, ctx->cmd.c_str());
        if (err != ZoomVideoSDKErrors_Success) {
            printf("[CMD] Send failed: %d\n", err);
        }
    }
    delete ctx;
    return G_SOURCE_REMOVE;  // One-shot — do not repeat
}
```